Availability of async tools in Claude Managed Agents (beta) can depend on who is calling and on how the session is configured, and Anthropic can also stop offering them. A withdrawal for new sessions doesn't take async tools away from sessions that already exist. When a create request is refused on any of these grounds, support can be contacted or the `async_tools` field dropped. The 400 response is recognizable by the words `is not available for this session`.